A bike-rental app's developer has a Foundry resource but no model to call yet. Claude in Microsoft Foundry needs a deployment, a model instance reachable through the API. In the new Foundry portal (**New Foundry** toggle on):

1. Select **Discover** in the upper-right navigation, then **Models** in the left pane.
2. Search for and select a Claude model. It is listed once, however many hosting options it supports.
3. On the model card, select **Deploy**, then **Custom settings**.
4. For a first Claude deployment, review the Azure Marketplace terms, select an industry, and select **Agree and Proceed**. This accepts the terms and subscribes to the Azure Marketplace offer.
5. Set the deployment name, model version and region scope.
6. Select **Deploy** and wait for provisioning to finish.

The choice between Azure and Anthropic hosting is made in step 5, through the model version.